**Question:** My Claude API request defines a web fetch tool, and a teammate's code uses a different `type` string than mine. Are these separate tools? Do I need to rename anything?

**Answer:** They are versions of the same tool. In the beta Messages API (POST `/v1/messages`), every web fetch version keeps `name: "web_fetch"`, and the `type` value picks the version. There are four: `web_fetch_20250910`, `web_fetch_20260209`, `web_fetch_20260309` and `web_fetch_20260318`. Switching versions means changing `type` and leaving `name` as it is:

```json
{"type": "web_fetch_20260318", "name": "web_fetch"}
```

The versions differ in which optional fields they accept. `use_cache` is available on `web_fetch_20260309` and `web_fetch_20260318`, and `response_inclusion` is available only on `web_fetch_20260318`.